WideSearch, in a 20-problem run measured by Anthropic, shows how unevenly spend can fall across a workload. The two most expensive problems carried 43% of the spend, and the cheapest half carried only 10%. Money goes to the hardest tasks even when nothing fails. Multimodel strategies on Claude Platform address this by spending frontier intelligence on that tail without paying frontier rates for the rest.